**Injected text patterns: `block_inserted`, `reminder_stripped`, `history_block_stripped`**

`block_inserted`, `reminder_stripped` and `history_block_stripped` all concern a per-turn text block in a user turn. Either the block was injected for one request and removed on the next, or it was added to the turn after the fact. The Claude API pairs these patterns with kind `blocks_removed` or `blocks_inserted`. They belong to preserved thinking, where a replayed `thinking` block is checked against the conversation that preceded it. In code, look for regular expressions that strip reminder tags and for inject-then-strip helpers.